**Q: I'm new to this and a little nervous. If my app uses up all the API credits from my Claude Max plan, will the overage show up on my subscription bill?**

No, API usage is never charged to your Claude plan. If the Claude Console organization linked to a Max, Ultra, or Team plan has no credits left, Claude API requests stop, and they stay stopped until the next monthly API credits come in. To resume sooner, open the Billing page in the Console at `platform.claude.com/spending/billing` and either buy credits or switch on auto-reload, which adds to your purchased balance. Organizations invoiced through Anthropic sales are the exception: their usage beyond the included credits is billed as usual.